The organization data export in Claude, available to Primary Owners of Team and Enterprise plans, does not contain security center attestation data. It holds the organization's conversation data and user data, but attestation data from the security center is one of the items left out of the exported file.